A tenant reports a cold radiator to a building-maintenance agent, which looks up the unit, checks the boiler log, and books a technician. The developer plans to switch reasoning off once the first lookup returns, treating the later requests as separate exchanges.

The Claude API counts them differently. A tool loop is a single assistant turn regardless of how many requests it needs, and the turn closes only when Claude delivers its full response. A user message that carries tool results extends the current turn instead of opening a new one, even though its role is `user`.

Each turn runs with one thinking setting. The agent should keep the `thinking` parameter the same through all three tool calls and the final reply to the tenant, then change it for the next turn if a different setting is wanted.